A space character appears in the Claude Code prompt when you expected a tap of `Space` to begin dictating. Check first whether the prompt contains text: in tap mode, where one press starts recording and another sends, existing text makes `Space` act as a normal space unless you are resuming a stopped recording. Sending or clearing that text lets you record. An empty prompt with the same symptom calls for enabling tap mode, which is done with `/voice tap`.